The writing-hookify-rules skill (hookify plugin, anthropics/claude-plugins-official) lays out six steps for creating a rule:

1. Identify the unwanted behavior.
2. Determine which tool is involved (Bash, Edit, etc.).
3. Choose the event type (bash, file, stop, etc.).
4. Write the regex pattern.
5. Create the `.claude/hookify.{name}.local.md` file in the project root.
6. Test immediately.

Testing can happen right away because rules are read dynamically on the next tool use.